`low`, `medium` and `high` are levels of the Claude API's `output_config.effort` parameter, which scales thinking and tool-call depth on models that expose it. Anthropic's published runs on research and knowledge work found the accuracy curve across them nearly flat. `low` surrendered a few points and cut cost per task by a third to a half. `medium` equaled `high` on accuracy at noticeably lower cost, so `high` added nothing measurable. The lower levels also run faster. These results are directional, and per-model figures change with each release.